A wedding florist wants drafts of her emails to local venues in a form that lets her grab one message and send it herself. She has never said which file format she likes. In Anthropic's small-business plugin, the outreach-composer skill tells Claude to check the owner's stored `Output preference` in the `## Business context` block, a shared style rule kept in `shared/artifact-style.md`, and never to default to a markdown file.

The default is a visual artifact: an HTML page in the house style with one card per prospect or sequence. Each message sits in a copy block, so any single message can be copied and sent by hand. If the florist's stored preference were "best for skill," she would receive the same visual artifact, because in the skill's words "the copy blocks are the point."